A salon owner keeps appointments in a booking app that isn't among the tools her reporting assistant knows about, and she wants those figures in her weekly numbers.

The report-builder skill in Anthropic's Small Business plugin describes its named connectors as "the tested paths, not a wall." When an owner wants the flow to use a tool that isn't connected or listed, the skill tells Claude to offer `build-connector`. That skill checks the connector directory first and otherwise connects through Zapier. It never hand-builds against a raw API.

Once the connection exists, the new tool joins report-builder like any other optional connector and operates under the same approval gates. The salon's booking data could then serve as a source for the report alongside whatever else is connected.